**My plugin loads, but its skills don't show up**

*Hoping someone can spot this. The Claude Agent SDK lists my plugin as loaded, great, but none of its skills appear. I put them straight into `skills/` as loose files like `skills/my-skill.md`. Isn't that enough?*

Not for the `skills/` directory. There, every skill gets a subdirectory of its own, and that subdirectory holds a file called `SKILL.md`:

```text
my-plugin/
└── skills/
    └── my-skill/
        └── SKILL.md
```

Move your file to `skills/my-skill/SKILL.md` and repeat that for each skill. Flat Markdown files belong to a different location, `commands/`. Claude Code supports both, though `skills/` is the one to use for new plugins. After restructuring, confirm that each skill is in the init message's `skills` list and invoke it as `/plugin-name:skill-name`.